**Two OAuth apps, one for my test server and one for my live server. Which one matters for connector sign-up?** Also, does the feature switch on by itself once the right app is configured?

**Answer:** The app that your live server uses is the one involved when you test sign-up from your connector and request its review. Your test app isn't used for those steps.

Configuration alone doesn't switch anything on. Sign-up from your connector, part of the signing in with Claude beta, is a dialog box in Claude that offers **Continue with Claude** to people who add your connector. For your listing, that dialog box remains off until you ask Anthropic to turn it on.